# How to load a Claude API key in Python without hard-coding it

The recommended way to hand a Claude API key to an application is an environment variable, a named value that the program reads at run time so that the secret is not written in the code. On a local machine, the python-dotenv package loads such values from a `.env` file.

**1. Create a `.env` file** in the project directory and put the key in it:

```
ANTHROPIC_API_KEY=your-api-key-here
```

**2. Exclude the file from source control.** Every `.env` file must be listed in the ignore file of the source control system, which for git is `.gitignore`. Skipping this step risks publishing the key along with the code.

```
.env
```

**3. Install the package:**

```
pip install python-dotenv
```

**4. Read the key in the Python script:**

```python
from dotenv import load_dotenv
import os

load_dotenv()
my_api_key = os.getenv("ANTHROPIC_API_KEY")
```

**5. Change the storage method when deploying to the cloud.** In a hosted environment such as AWS, GCP, Azure, Vercel or Heroku, encrypted secret storage is preferred over dotenv files. Add the key to the provider's secret management solution and let it pass the key to the application as an environment variable. Some providers offer several secure ways to inject environment variables, and the provider's own documentation explains how to add the key.

**6. Scan the repository regularly.** Check source control for secrets that were committed by accident. With secret scanning as a routine part of the development workflow, an exposed Claude API key or other sensitive value can be caught and its exposure prevented.